**Planning outings in a city you have never visited**

A retired schoolteacher is heading abroad next month and wants to fill her days with guided walks and an excursion or two outside the city. She already uses Claude to think through her plans and would like to look for these outings there as well.

The Civitatis plugin, listed in the Claude marketplace, is made for this. It lets travelers search, plan and book guided tours, day trips and activities in destinations worldwide. All three of her needs are covered: finding what is on offer, arranging it into a trip, and reserving a place.

To get it, she opens the marketplace page at claude.com/marketplace/plugins/civitatis and selects "Add to Claude", which opens in a new tab. She can then begin by asking about the city she is visiting.